`npi_verify_credentials` is the batch validation tool of the NPI MCP connector. It validates NPIs, the 10-digit numbers used to look up providers, by checking format validity and confirming registration status in NPPES. The Healthcare MCP Tool Reference, part of the Prior Authorization Review Skill in Anthropic's anthropics/healthcare GitHub repository, lists it among the connector's tools.